**Foundry-hosted Claude behind our customer-facing app. Who performs the link to Anthropic, us or them?**

Your Anthropic account team does it. When a company's own customers use Claude through its product on Claude in Microsoft Foundry, the company doesn't link its Azure subscription itself in Anthropic's Verification Portal. What gets linked is also different: the account team links your Foundry organization instead of you linking the subscription.

In practice, skip the self-service steps of clicking **Link account**, entering the subscription and directory (tenant) IDs, and running the two Azure commands. Contact your account team and ask them to link the Foundry organization. Getting this right up front matters, because you can't unlink a linked cloud account yourself.